Yuki, a wedding photographer, opens her daily overview and notices that the list of urgent items she usually sees isn't there. No error appeared, and she wonders what happened.

One explanation is the Gmail fallback in the business-pulse skill, part of Anthropic's small-business plugin. The skill describes Gmail authentication as "intermittently flaky" and plans for it. If the Gmail call errors, Claude is told to skip the Watch List section silently and not to surface an error in the middle of the pulse, the skill's one-page brief.

The failure is still recorded. Claude notes it in the appendix with these words:

```
Gmail unavailable
```

If Yuki finds that note in the appendix, she knows the Watch List was left out because the Gmail call errored.